# Choosing an effort level for Claude Fable 5.1: what changes at each end

The effort setting on Claude Fable 5.1 has levels that include `low`, `high`, `xhigh` and `max`. Both ends of that range bring a behavior to plan for.

**If the turn depends on search or retrieval and you run `low`:** expect fewer tool calls. Compared with Claude Fable 5, Claude Fable 5.1 at `low` effort calls search and retrieval tools less readily and answers from memory more often. Effort can be changed mid-conversation, so in some cases the simplest remedy is to raise it on the turns that need a lookup and leave the rest of the conversation alone.

**If the request asks for a long deliverable:** begin at `high`, the recommended starting point. At `xhigh`, and even more at `max`, Claude Fable 5.1 can spend longer thinking before the reply begins. Asked for something like a complete rewrite of a long document, it might compose much of the text in its thinking and then produce it a second time as the answer. You wait longer and use more output tokens.

**If you are considering `xhigh` or `max` anyway:** move up only where your own measurements show better quality. Then size `max_tokens` for the thinking plus the reply. Both draw on one limit, and a response that reaches it before finishing is cut off, so a value based only on the expected reply length may not leave enough room.

| Situation | Choice |
|---|---|
| `low` effort, answers coming from memory | Consider higher effort on the affected turns only |
| Long deliverable, no measurements yet | `high` |
| Long deliverable, measured gain | `xhigh` or `max`, with `max_tokens` covering thinking and reply |